**Q: Could someone show me the smallest curl command that creates a service account on the Claude API? I'd like to test it from a terminal first.**

This call to Create Service Account sends `name`, the only required body parameter:

```bash
curl https://api.anthropic.com/v1/organizations/service_accounts \
    -H 'Content-Type: application/json' \
    -H 'anthropic-version: 2026-10-21' \
    -H "Authorization: Bearer $ANTHROPIC_API_KEY" \
    -d '{"name": "ci-deploy-bot"}'
```

Don't be misled by the variable name. The Bearer value in `$ANTHROPIC_API_KEY` must be an OAuth access token with the `org:admin` scope, since this endpoint does not accept Admin API keys. You can get the token from `ant auth login --scope org:admin` or from a workload identity federation rule. The `anthropic-version` header is optional. Because the body omits `organization_role`, the new account gets the default `developer` role.